**We're building support chat into our Android app and want to react to unread messages, errors and so on. Which callbacks does the Zoom plugin's chat example hook into?**

Six of them. The Android Contact Center chat pattern in the Zoom plugin (anthropics/knowledge-work-plugins) passes an anonymous `ZoomCCChatListener` object to `service.addListener` and overrides these methods, leaving each body empty:

```kotlin
service.addListener(object : ZoomCCChatListener {
    override fun unreadMsgCountChanged(count: Int) {}
    override fun onClientEvent(event: ClientEvent) {}
    override fun onEngagementEnd(engagementId: String) {}
    override fun onEngagementStart(engagementId: String) {}
    override fun onLoginStatus(status: IMStatus?) {}
    override fun onError(error: Int, detail: Long, description: String) {}
})
```

For your two cases, `unreadMsgCountChanged` receives an `Int` count, and `onError` receives an `Int`, a `Long` and a `String` description. The `status` parameter of `onLoginStatus` is nullable.